An infrastructure manager, Adaeze, looks after a fleet of build machines that her company already operates. Developers like starting Claude Code work from their browsers and phones, and she wants that work to execute on the company's machines.

Claude Code self-hosted environments cover this: they let an organization run cloud sessions on its own infrastructure, as an alternative to Anthropic-hosted environments. Every surface that starts a cloud session can route to a self-hosted environment: the Desktop app, the Claude mobile app, claude.ai/code, `claude --cloud` in the terminal, cloud scheduled tasks, and Claude Tag, which starts sessions from Slack. A Claude Tag session there has additional requirements before it can use Claude Tag bundles.

Cloud sessions are available on Pro, Max, Ultra, and Team plans, and for Enterprise users with a seat that includes Claude Code.